While saving chat history for a home-renovation planner, a developer notices a long unreadable string in Claude's responses and considers dropping it to tidy the database:

```json
{
  "type": "thinking",
  "thinking": "",
  "signature": "EosnCkYICxIMMb3LzNrMu..."
}
```

That string should stay. It belongs to thinking, the Claude Platform feature in which Claude works through a problem before answering. Each thinking block in a Messages API response holds a `signature`, which is an encrypted copy of the full thinking. Claude can pick it up in a later turn. The readable part of a block is only a summary or empty, while the signature carries the full reasoning in encrypted form.

When the homeowner asks a follow-up about the budget, the planner should add the whole earlier response to `messages`, with thinking blocks unchanged, even empty ones, so Claude keeps its earlier reasoning.